AI actions in Contentful can be created, deleted and retrieved with tools named for those operations: `create_ai_action`, `delete_ai_action` and `get_ai_action`. A fourth tool, `get_ai_action_invocation`, refers to an invocation of an action. These identifiers are among the tools shown on the Claude marketplace listing at claude.com/marketplace/plugins/contentful-mcp, the page for Contentful MCP.